Running a long agent job at `low` or `medium` effort raises the chance that Claude Fable 5.2 hands control back with steps undone. A developer might see a reply that ends with an offer to continue, a rundown of unfinished items, or a report that a call timed out followed by no further action. Each of these endings is a case of early stopping, a behavior that Claude Fable 5.2 sometimes shows on multistep work. It is not limited to the lower effort settings, but it appears there more often.